**Which email address to type into the setup form**

A contractor is wiring Claude into a museum's audio-guide script generator, hosted on Google Cloud. The setup flow asks for a contact email address. He is about to enter his own, although his contract ends next month.

It helps to know how the address is used. In Claude Models on Google Cloud (Anthropic managed), the Anthropic-run Claude API reached through a Google Cloud project, Anthropic uses the contact address for setup and service notices. The setup link goes there as well. One further use is conditional: if an organization enables HIPAA readiness, Anthropic also records this address with its acceptance of the Business Associate Agreement (BAA).

Since service notices go to that mailbox, an address that museum staff will keep reading serves better than his own. Someone must be able to open the setup link sent to it.